# Properties that a Compliance API key acquires at creation

Credentials for the Claude Compliance API are settled at the moment they are issued. This holds for both key types: the Compliance Access Key (`sk-ant-api01-...`), available to organizations in a Claude Enterprise tenant, and the Console Admin API key (`sk-ant-admin01-...`), created by an organization admin in the Claude Console.

For a Compliance Access Key, two properties are fixed. The first is coverage. A Claude Enterprise tenant has one parent organization with linked organizations beneath it, and a key covers either a single organization or everything under the parent. A key that must span all of them is created as a parent-organization key under Centralized Management, at admin.claude.com; the API settings steps in claude.ai do not produce one. The second property is the scope set, which is immutable. When an integration comes to need other permissions, its owner creates a new key with the desired scopes and deletes the old key afterward.

For a Console Admin API key, timing decides what it can reach:

| Reach | Condition at creation |
| --- | --- |
| Activity Feed (`read:compliance_activities`) | The Compliance API is on for the organization |
| Safety Cases and Safety Notices | The Safety Cases API is available to the organization |

Such a key never gains Compliance API scopes later. One created before the Compliance API was enabled for the Claude Console organization stays without `read:compliance_activities` even after enablement, so reading the feed takes a new key. A Compliance API endpoint that requires any scope outside this table responds to a Console Admin API key with 403 Forbidden.